**When the view-pdf skill applies**

Tomasz is a doctoral student with a draft chapter exported to PDF. He would like to have the pages in front of him while he and Claude highlight passages and go over comments, and he is unsure whether such a request is covered.

It fits the `view-pdf` skill in the PDF Viewer plugin for Claude. The skill is described as an "Interactive PDF viewer", and its description sets out when to use it: when the user wants to open, show, or view a PDF and collaborate on it visually. The examples given are annotating, highlighting, stamping, filling form fields, placing a signature or initials, and reviewing markup.

Both parts of that condition hold for Tomasz. He wants the chapter shown, and he wants to work on it visually through highlights and markup review, two activities that the `view-pdf` description names.